**A coworker asked which version of the Claude Desktop app I have, and I honestly don't know where to look. Can someone point me to it?**

The version is in the About window, and the path depends on your operating system:

* **macOS**: click **Claude** in the menu bar and choose **About Claude**.
* **Windows**: open **Help** and choose **About Claude**.

You don't have to retype the number. Click the version number and Claude Desktop copies it to your clipboard, ready to paste into a message to your coworker.